To tell the model what an existing sandbox folder contains and what to do with it, a create-session request for Claude Managed Agents on Amazon Bedrock (beta) can attach two pieces of context to a `sandbox_path` resource. A summary of the contents, 1024 characters at most, goes in `description`. Guidance on usage has the larger allowance of 4096 characters and goes in `instructions`. Either one can be omitted or sent as null.

```json
{
  "type": "sandbox_path",
  "path": "/opt/glossary.txt",
  "description": "Product glossary",
  "instructions": "Use these terms when naming features."
}
```